# Design note: conservative defaults in `/claude-api latency-optimize`

The `/claude-api latency-optimize` workflow reduces the time a Claude API application takes per task. Users do not answer every question it could ask, so it states an assumption and continues. These defaults protect the application's current behavior.

**Owned or pinned parts.** A prompt that belongs to someone, or a model fixed by contract, stays untouched. The workflow names such items together with the first change it proposes, so the user can see what was set aside.

**Quality.** A smaller model or lower effort might be faster and score lower. Unless told otherwise, the workflow keeps a change that can alter answers only if it scores no worse than the current setup on the project's eval, allowing for the normal noise between runs. A user may permit a drop. The floor is then the number that user supplied or, without one, the score the eval counts as passing.

**The second wait.** Applications often care about two timings. While whole-task time is being cut, a candidate may delay the first visible output, meaning the first text or tool call. The assumed worst acceptable value for that second timing is today's value.

**Applying results.** Once the measurements exist, the workflow asks which result to apply. The choice belongs to the user, and with no answer nothing is applied.

The two kinds of default differ in how they are reached. Pinned items, the quality bar and the second wait are announced as assumptions and raised as questions only if the code makes them doubtful. Applying a result always needs the user's explicit yes.